A platform engineer on Linux is troubleshooting the background service that her policy-confined agent sandboxes depend on, and she needs to know where it logs and where its settings live. She is running `openshell/`, the self-hosted sandbox demo in anthropics/claude-quickstarts that runs each session in an NVIDIA OpenShell sandbox confined by `policy.yaml`. The service is the OpenShell gateway, and the demo's `start.sh` exits before building if no gateway answers.

On Linux she reads the gateway's log with:

```
journalctl --user -u openshell-gateway
```

The gateway's config file is `~/.config/openshell/gateway.toml`. It opens with these lines:

```toml
[openshell]
version = 2
```

If she restarts the gateway, every running sandbox stops, so the demos' runbook says to do that when no session is live.